**I've added a bunch of MCP servers to my laptop over the months and lost track. How should I clean up?**

Open your client's Model Context Protocol (MCP) configuration and go through each entry until you know every server listed. Remove the ones you don't use. For those that remain, confirm that each came from an identifiable publisher and that its version is pinned, meaning fixed to a specific release. Then ask whether the server needs anything from your machine. One that needs nothing local should run remotely, not as a local process. The cleanup matters because a local MCP server is code from the internet running under your user account, able to read whatever that account can read.